It is the end of the day and Oluwaseun wants to close his terminal, but Claude Code still has subagents working in the background on a dependency audit. Quitting brings up a dialog titled `Background work is running`.

From Claude Code v2.1.198, that exit dialog began offering `Move to background and exit`, which is the option he wants. Background sessions are listed in agent view, the research-preview screen opened with `claude agents`, where he can come back to the audit later. The same release extended the exit handoff, which carries work past the process's exit, to background subagents. They resumed from their transcript on the next wake instead of being reported as failed.